Quantium, an Australian AI and data analytics company, has a relationship with the data platforms Snowflake and Databricks. Justin Spratt of Quantium gave the reason in a Claude Enterprise Q&A with Anthropic: data-platform partnerships matter when customers treat the agent layer, where AI agents are built, as a choice separable from their infrastructure. He said "the governance layer and pipelines are strong." For those customers, he added, data governance is a gating issue.